An `rbac_group` object is what the Claude Enterprise Admin API returns after `POST /v1/organizations/rbac_groups` creates a group. It carries `type: "rbac_group"`, an `id` prefixed with `rbac_group_`, the `name`, `source_type: "direct"`, an empty `role_ids` array, and the timestamps `created_at` and `updated_at`. The value `direct` marks a group that the enterprise created itself.

```json
{
  "type": "rbac_group",
  "id": "rbac_group_01UvWxYzAbCdEfGhIjKlMn",
  "name": "Engineering",
  "source_type": "direct",
  "role_ids": [],
  "created_at": "2026-07-09T18:00:00Z",
  "updated_at": "2026-07-09T18:00:00Z"
}
```